A housekeeping manager at a hotel wants a short training on room turnover, with a quiz at the end. Her team speaks several languages, and she expects to revise the material once she sees it.

The hotel uses Oneteam, and Oneteam's connector in the Claude marketplace includes academy and onboarding features. The academy is where Oneteam's courses live. Through the connector, Claude can create academy courses with content and quiz modules, update modules and screens, and translate a course into other languages. The connector's tools include `create_academy_course`, `update_course_module` and `translate_course`.

In the conversation, she could describe the training and ask Claude to build a course with a content module and a quiz module. If a screen needs different wording, she can ask Claude to update it. When the course reads correctly, she can ask for translations into the languages her team uses.